A car-wash chain's developer liked steering her pricing agent from the terminal so much that she pasted the same command into an unattended job, hoping it would capture the agent's activity and nudge it with fresh weather data.

`ant beta:sessions connect` (`ant` CLI 1.32.0 or later) is the wrong fit there. Unless `--web` is passed, it requires an interactive terminal, and `--web` instead opens the session viewer in a browser.

For scripts that work with a Claude Managed Agents session, the `ant` CLI has two other commands. `ant beta:sessions:events stream` streams the session's events, which covers capturing activity. `ant beta:sessions:events send` sends events, which covers the nudge. She moves the job to that pair and keeps `connect` for the times when she is at the keyboard.